Parents who use a youth soccer league's app expect a printable PDF schedule, coaches want a standings spreadsheet, and the league has its own house rules for formatting rosters. The developer is deciding what to attach to the agent.

Skills are one part of an agent config in Claude Managed Agents. Four prebuilt ones match common office outputs: `xlsx` for spreadsheets, `docx` for documents, `pptx` for slide decks and `pdf` for PDFs. The schedule and standings call for `pdf` and `xlsx`; the other two are unnecessary unless the job produces those formats. The roster rules belong in a custom skill, attached by its `skill_id`.

A single session can carry up to 500 skills. That limit covers prebuilt and custom skills combined, not 500 of each.